**Reviewing the startup code of a Claude Managed Agents client**

A reviewer reading the lines that launch a Claude Managed Agents run should check their sequence. The expected order has three steps:

1. Create the session with `sessions.create()`.
2. Open the session's event stream.
3. Send the event that starts the work.

That last event is called the kickoff, either `user.define_outcome` or `user.message`. Code that sends it ahead of step 2 needs its lines swapped, because the stream must be open first.